**A renderer that assumes every message has words**

A real-estate valuation tool displays the guidance its agent gets from Claude Opus 4.8, which arrives as readable text. The rendering code handles only text, and a test harness replays received content back into sessions.

Both habits are fragile in Claude Managed Agents (beta). The advisor, the model consulted mid-turn by the session's primary thread, sets the policy on whether clients see its advice, and that policy can change without any API change. The renderer should handle both `text` blocks and `redacted` blocks, the placeholder `[{"type": "redacted"}]` that stands in for hidden advice. It needs no view for the advisor's thinking, which is never surfaced.

The harness must leave placeholders out. Clients can't send `redacted` blocks, and an event containing one is rejected with a 400 validation error. Advisor models aren't offered on Amazon Bedrock.